Recovering from a failed state Medicaid policy fetch in the anthropics/healthcare fraud-detection skill ends with an in-place edit of that state's config, `state-policy/<st>.json`: a new `docs[].url` goes in and `lastVerified` is bumped. To find the new location, the skill's REFERENCE-DATA.md starts from the config's `index` URL, which usually keeps working, and reads `siteArchitecture` to know what the site will look like. That index page is opened in Chrome with `mcp__claude-in-chrome__navigate` plus `get_page_text`.